Wei Ling's custom dashboard parses Claude Code's wire protocol without the SDK's help. On some older machines it shows "no approvals waiting", and she doubts that the message is true.

Her code treats a missing `pending_permission_requests` field as an empty list. That array, found on the control-response wrapper of a successful `initialize`, lists permission requests the Claude Code process has issued and not yet resolved. On Claude Code v2.1.268 or later it is always present, and it is empty when the process has no unresolved request. Earlier versions could omit it.

The dashboard needs three cases. A populated array means requests are waiting, and an empty array means none are. A missing field signals an older CLI and is no proof that nothing is pending. Apps built on the TypeScript Agent SDK's `canUseTool` callback have the array read for them.